**Q: With Zoom's JavaScript RTMS library, can one handler cover meetings, webinars and Video SDK sessions without branching on the ID? I believe it can.**

You're right. In the quick start of the `zoom-rtms` skill (partner-built Zoom plugin, anthropics/knowledge-work-plugins repository), the `@zoom/rtms` SDK for Zoom Realtime Media Streams (RTMS) accepts both `meeting_uuid` and `session_id` transparently and handles all WebSocket connections automatically. The code filters webhook events to the three start events, creates a client, registers handlers for audio, transcript and join confirmation, then joins with the payload:

```javascript
import rtms from "@zoom/rtms";

const RTMS_EVENTS = ["meeting.rtms_started", "webinar.rtms_started", "session.rtms_started"];

rtms.onWebhookEvent(({ event, payload }) => {
  if (!RTMS_EVENTS.includes(event)) return;

  const client = new rtms.Client();

  client.onAudioData((data, timestamp, metadata) => {
    console.log(`Audio from ${metadata.userName}: ${data.length} bytes`);
  });

  client.onTranscriptData((data, timestamp, metadata) => {
    const text = data.toString('utf8');
    console.log(`${metadata.userName}: ${text}`);
  });

  client.onJoinConfirm((reason) => {
    console.log(`Joined session: ${reason}`);
  });

  client.join(payload);
});
```